A model that appears in Claude Code may be absent when you pick one for Claude in Slack. Claude Tag builds its list from the models the organization allows for Claude Code and then drops those it doesn't support. What you choose becomes the starting model for new sessions at that level. The control is the **Model** row, available on the main Claude Tag page for the organization and on every workspace's and channel's page.